On a fresh laptop, an engineer at a parking-payments app has signed in only once, with `ant auth login --profile admin --scope org:admin`. His Claude API Terraform configuration has an aliased admin block for organization resources and an unaliased block for Managed Agents resources.

At a terminal, the unaliased default block of Anthropic's Terraform provider uses the active `ant` profile, and his login made `admin` active. The default block should run on a workspace login instead, so that each block holds only the access it needs. Normally the switch is:

```bash
ant profile activate default
```

This laptop has no profile named `default` yet, so he creates one:

```bash
ant auth login --profile default
```

Each login makes its profile active. A variable earlier in the lookup order, such as `ANTHROPIC_API_KEY`, wins over a login, so he unsets it.